**Why a background watch ended after 5 minutes**

A background watch in Claude Code that stops after 5 minutes has reached its default deadline. Longer deadlines are possible up to 30 minutes, or up to 10 minutes when the run is non-interactive and was given a single prompt with `-p`. Claude receives a single notice when time runs out and can restart the watch if the need remains. These limits cover every watch Claude starts with the Monitor tool.